Rafael already wrote a `PreToolUse` hook for Claude Code and now wants similar approve, refuse, or confirm logic for model changes. He plans to copy his old output format and wonders which parts carry over.

The shape does carry over. A `PreModelSwitch` hook (Claude Code v2.1.251 or later), which runs before a requested model switch, can return `permissionDecision` and `permissionDecisionReason` inside a `hookSpecificOutput` object. Three decisions are accepted:

- `"allow"` lets the switch proceed and skips the confirmation Claude Code shows while the prompt cache is warm
- `"deny"` cancels the switch
- `"ask"` prompts the user to confirm, which only `/model` in an interactive session can display

```json
{
  "hookSpecificOutput": {
    "hookEventName": "PreModelSwitch",
    "permissionDecision": "allow"
  }
}
```

Rafael must leave three things out of his copy, because `PreModelSwitch` does not accept `"defer"`, `updatedInput`, or `additionalContext`.